Sixteen headers is the most that a single Claude Tag Bundle credential of type `bearer` can carry, and one is the fewest. Sizes are measured in bytes: 8,192 for a header's `value` and 128 for its `name`. A seventeenth header or an oversized value makes the Claude Tag API (beta, Claude Enterprise organizations only) return a `400` that has no error code. These bounds apply to `headers` inside `auth`.